An operations assistant for a bike-sharing network saves every string that Claude uses to look through its tool catalog. The developer gave the database column 255 characters and now needs to know whether that is wide enough.

The answer depends on which variant of Claude Platform's tool search tool the app uses. Tool search loads tool definitions on demand, and its search input has a maximum length per variant:

| Variant | Input | Maximum length |
| --- | --- | --- |
| Regex | Pattern | 200 characters |
| BM25 | Query | 500 characters |

A 255-character column holds any valid regex pattern. It could cut off a valid BM25 query, so that variant needs 500 characters of room.

An oversized regex pattern is worth logging too. A pattern past 200 characters comes back in a 200 response whose body contains a `tool_search_tool_result_error` with `error_code` set to `invalid_tool_input`.